Sometimes an MCP server's authorization server gives no clear answer after an administrator asks it to trust an identity issuer for enterprise managed authorization (auto-connect). The issuer might be trusted or might not, and the connected service behind the MCP server is the party to ask. The Claude Compliance API feed marks this case "unconfirmed", an acceptance as "success" and a refusal as "refused". A fourth value, "unspecified", never appears in emitted events. These values belong to the `outcome` field of the `mcp_server_managed_auth_issuer_registered` activity from GET `/v1/compliance/activities`.